**Q: Which key in `settings.json` configures a Claude project? I configure Claude Code there already.**

None does. Settings for a Claude project (Projects, public beta on Pro, Max, Ultra, Team, and Enterprise plans) are changed at claude.ai/code or in the desktop app, not in `settings.json`. There are two ways to open **Project settings**: select **Settings** in the project's sidebar menu, or click the gear in the project header.

Settings save as you change them. When you're editing a text field, such as the goal or the instructions, it shows **Save changes** and **Discard** until you leave the field.